The prediction mechanism in AI models like Claude is much more complex than most people would think. Saying that these models work by prediction is accurate, but the word makes the process sound simpler than it is. Claude Academy raises this point about AI models in general, without singling out a model version, in its video tutorial "What happens when you talk to AI?"